A network engineer had sent his Claude apps gateway's Bedrock traffic to a custom endpoint by exporting a variable in the gateway's environment. Following an upgrade, the variable had no effect. Claude Code 2.1.321, released on November 9, 2026, changed the gateway so that its Bedrock, Vertex and Foundry upstreams ignore the `ANTHROPIC_*_BASE_URL` variables in the gateway's environment. An upstream is the provider that the gateway passes requests on to. The supported way to use another endpoint is to set `base_url` on the upstream itself. His fix is to take the address from the environment variable and put it in `base_url` on the Bedrock upstream. A gateway that relied on the same variables for Vertex or Foundry needs the same move, because all three upstream types were covered by the change.